**Citations on search results in the Claude API**

Citations on search results make Claude's answer arrive with the title and source of each document it used. A search result is a retrieved document that an app sends to Claude in a `search_result` block, and citations must be enabled on it. In a store's help center app, the source is the article's web address. Next to the sentence "You can start a return from the Orders page," the app can therefore display a link to the article "How to return an item," which the customer can open to read more or double-check the answer.